The lifecycle of Claude Opus 4.5 has three dates: release on November 24, 2025, deprecation on November 23, 2026, and retirement on January 22, 2027. Its status on the Claude API is Deprecated, which means that the model is still functional but no longer recommended. Code that calls `claude-opus-4-5-20251101` keeps working during the deprecation period, and Claude Opus 5.6 is the recommended model to move to.